**Q: I messaged @Claude in our Slack and it said the workspace isn't set up for Claude Tag. I'm new to this, so did I do something wrong?**

No. That reply is what people get when they mention or message `@Claude` in a Slack workspace that no Claude organization has paired. Pairing is the step that connects a Slack workspace to a Claude organization so that Claude Tag, the replacement for the retired earlier Claude in Slack app, can answer there.

This is fixed on the admin side. An admin opens `claude.ai/admin-settings/claude-tag` and runs setup for the workspace. Once it's paired, channels and the DMs of users with linked claude.ai accounts answer with the New version (Claude Tag) by default.